When a browser in a Next.js App Router app needs a Zoom Video SDK signature (the signed JWT for joining a session), it sends a topic and a role to the server and gets JSON back. The partner-built Zoom plugin for Claude, in Anthropic's knowledge-work-plugins repository, handles this with `export async function POST(request: NextRequest)`. Input is unpacked by `const { topic, role } = await request.json();` and the reply is `NextResponse.json({ signature })`. Both `NextRequest` and `NextResponse` come from `next/server`, and the file holding the function is `app/api/signature/route.ts`.